"Half a slide is better than none," reasoned the developer of a lecture-slide generator for pharmacology instructors, and so the tool keeps whatever bullet points Claude produced before it stopped.

That policy is wrong when the Claude API response is a refusal, which is what comes back when a safety classifier declines a request before or during output. On `stop_reason` equal to `refusal`, the tool should discard the partial output. In its place goes either the `explanation` from `stop_details` or a message that the app writes itself. Because `explanation` can be `null`, the app's own message needs to exist in any case.

The generator's live preview streams text onto the slide, which adds a second case. A streaming refusal can come after text is already on screen, so the preview must be able to clear bullets that the instructor has seen.